**Advancing `cache_control` keeps earlier hits**

`cache_control` marks a prompt-cache breakpoint on a content block in a Claude API request:

```json
"cache_control": {"type": "ephemeral"}
```

Multi-turn code typically moves it to the last block of the newest turn on each request. Doing so does not invalidate anything, because blocks that carried the marker earlier are still cache hits. In a diff of consecutive payloads, the marker's shifting position is noise and should be stripped out first.